**I had it in my head that Claude Opus 4.8 tops out at a 200K context. What does the API actually report for it?**

The figure is five times that. For `claude-opus-4-8` (Claude Opus 4.8), the Claude Models API reports `max_input_tokens` of 1000000, which is the context window, and `max_tokens` of 128000, which is the output maximum. The same response marks `image_input` (vision), `structured_outputs` and `effort` as supported, with the `low` and `max` effort levels among those flagged as supported. To confirm in the Python SDK, with `client` as your API client:

```python
m = client.models.retrieve("claude-opus-4-8")
print(m.max_input_tokens, m.max_tokens)   # 1000000 128000
```